Halfway through drafting a garden layout, the agent in a landscape-design app is planning a patio where the old oak stands. The homeowner types, "Keep the tree." So far the developer has let the agent finish the wrong plan and corrected it afterward.

Claude Managed Agents (beta) can stop the work in progress. A `user.interrupt` event halts the running agent, and a `user.message` placed after it supplies the new direction. One send call can carry both, with the interrupt listed first in `events`. In the Python SDK:

```python
client.beta.sessions.events.send(
    session.id,
    events=[
        {"type": "user.interrupt"},
        {
            "type": "user.message",
            "content": [
                {"type": "text", "text": "Keep the oak and move the patio east."},
            ],
        },
    ],
)
```

Here the interrupt carries only its `type`. The agent starts its next turn with the message that follows it.